Tagging each new registrant by hand is the kind of manual work an organizer can ask Claude to automate. In one published example, the company tag comes from the registrant's email domain, a title containing CEO, CFO or Founder earns a C-Suite tag, dietary restrictions are tagged from the intake question, and people from the organizer's top 20 accounts are flagged as VIP. The example belongs to the RSVPify connector's listing in the Claude marketplace.